# How a multi-segment video stays coherent in the QuickDesign skill

The QuickDesign skill, published in the anthropics/claude-plugins-community GitHub repository, lets a Claude Code agent drive QuickDesign's image and video generation. Its narrative-arc reference covers commercials built from several segments, each rendered by Seedance (the QuickDesign CLI lists Seedance 2.0, including reference-to-video). It assigns coherence to three connected layers.

The first layer is the reference image, which fixes identity, wardrobe, the look of the location and the feel of the lighting. The second is the `--reference-audio` flag, which keeps the voice character constant from segment to segment. The third is the narrative arc, a planned storyline of three beats (open → reveal → close) that gives the cuts their meaning.

The arc comes before any prompt is written. One arc is chosen, and each segment's action line has to move it forward. Three unrelated micro-actions leave Seedance without a through-line, and the output is random gestures.

Two parts of the prompt text do supporting work. Location continuity comes from the setting pin, a line of this form:

```
"in the same exact setting throughout — <specific scene tokens>"
```

Props and accessories are covered implicitly by the action description, because Seedance follows the prescribed action: if the line says "she bites the crystal", the crystal is in the shot.

That coverage has a limit. When the state wanted in a segment conflicts with the reference image, the image prevails, since Seedance treats it as a strong visual anchor and not just a style hint. The line "mouth is now empty — no crystal visible" cannot reliably override a reference in which the crystal is in the mouth.